Kofi runs sales operations and wants Claude to report today's open deals from his company's customer database. He wrote a folder of instructions naming the service and telling Claude to look up current figures there, but instructions alone give Claude no way in.

What Kofi wrote is a custom skill, a folder with a `SKILL.md` file that Claude loads when a task matches its description. A skill can't reach another service itself. Live data from another service is what an MCP connector provides, so a connector is the piece he is missing.

His work isn't wasted, because a skill can tell Claude how to use a connector. With an MCP connector supplying the live deal data, the skill's instructions can explain how his team uses that tool, such as which records count as open and how to lay out the report.